**Q: I've administered our developer tooling for years and we're moving Claude Code from Console to Claude Enterprise. Sandbox mode is already forced on. Is there a separate control to stop commands from running outside the sandbox?**

There is: `sandbox.allowUnsandboxedCommands`. Setting it to `false` in Claude Code managed settings blocks unsandboxed command execution. It is a different key from `sandbox.enabled`, which forces sandbox mode when set to `true`. Watch the values, because the blocking value here is `false`.

Managed settings outrank command-line arguments, project settings and user settings. They arrive either from the Enterprise admin console (server-managed) or from IT as a `managed-settings.json` file or OS policy (endpoint-managed). Keep both sandbox keys in the same channel, since any server-managed keys cause endpoint-managed settings to be ignored.